In her first week, a sales development rep writes to a prospect: "I wanted to reach out because I think our product could be a great fit." Her manager calls it weak, and she wants to know what to change. The cold outreach example in before-after-examples.md, from Tribe AI's Brand Voice plugin for Claude Cowork, rewrites that same opening for a fictional B2B SaaS company.

Its annotations name three voice attributes. The rewrite is Confident because it leads with a bold claim and specific data in place of "I think our product could be." It is Data-driven because concrete numbers (23%, 18%, $12M, all illustrative) replace the vague "more productive." It is Direct because it gets to the point immediately and drops "I wanted to reach out." The rep would apply these edits with her own company's figures.